A systems administrator maintains two stripped-down Linux servers, and Claude Desktop users can't finish setting up an SSH remote session on either. Sign-in works, but setup on the host fails afterward. Under **View details**, one server's card shows `[SFTP_UNAVAILABLE]` and the other shows `[SFTP_NOT_STARTED]`.

The two codes call for different work:

* **`[SFTP_UNAVAILABLE]`**: enable `Subsystem sftp` in the host's `sshd_config`, the SSH server's configuration file.
* **`[SFTP_NOT_STARTED]`**, on the card `SFTP doesn't start on <host>`: open a terminal on the device that runs Claude Desktop and run `sftp` with the same host to see what stops it. Then check the settings and files that the message names.

The first fix is an edit on the host, while the second begins with a test from the user's own device.